**Finding the Python SDK version that first supported a model**

To see whether an installed Anthropic Python SDK release postdates a model's addition, compare it with these releases:

| Date | Version | Model added |
|---|---|---|
| 2026-07-24 | 0.120.0 | `claude-opus-5` |
| 2026-06-30 | 0.114.0 | `claude-sonnet-5` |
| 2026-06-09 | 0.108.0 | `claude-mythos-5`, `claude-fable-5` |
| 2026-05-28 | 0.105.0 | `claude-opus-4-8` |
| 2026-04-16 | 0.96.0 | `claude-opus-4-7` |

A project on 0.114.0, for example, has every model listed except `claude-opus-5`.